**Error code `plugin_not_available`**

`plugin_not_available` is an HTTP 400 error code of Update Bundle Plugins, the beta Claude API method that replaces the Plugins of a Claude Tag Bundle. It is returned when the update adds a Plugin that is not available to the organization. Every Plugin that an update adds through `plugin_ids` has to be available to the organization and has to be given as an identifier starting with `plugin_`. Entries that the Bundle already holds can always be kept.